Rosa manages a small architecture studio and spends most of her week in client and contractor meetings. She takes notes by hand when she can, loses half of them, and wishes she could simply ask Claude about a conversation from last month.

TwinMind is built for that gap. It is an AI meeting memory app, and it appears in the Claude marketplace with the tagline "AI notes & Memory." Its listing says that TwinMind captures and transcribes meetings automatically, so Rosa wouldn't need to write anything down during them. The listing also says that TwinMind makes all of that material searchable and retrievable directly from Claude. For Rosa, that means the record of her meetings would be something Claude can look up when she asks, through the TwinMind connector that she adds to Claude from the marketplace page.